**What happens in Small Business plugin onboarding if there's no connector for my bookkeeping tool?**

The `smb-onboard` checklist in Anthropic's Small Business plugin has Claude ask what you use, then take one of three paths in order, stated once with the trade-off in one line. If the plugin has the connector, Claude guides the connection. If not, it offers `build-connector`, which checks the connector directory and otherwise connects through Zapier, and it says what the connection unlocks and costs in setup time. If you decline Zapier or have no tool in that category, Claude runs the recipe's zero-connector path (CSV, pasted text) and moves to the next category, naming only the category, never a product, when saying what would make it deeper.